A team lead at a furniture maker wants her staff to work with company documents through Claude, and she asks whether a junior colleague would suddenly be able to reach folders that are closed to him today. The company uses Voltn, a European file sharing and collaboration platform. According to the listing for the Voltn connector in the Claude marketplace, each user signs in with their own Voltn account through OAuth, a sign-in method used to authorize the connection. The listing also states that every action runs with that user's existing permissions. So, as the listing describes it, the junior colleague working through Claude acts with the same Voltn permissions he already has, and the team lead acts with hers.